Only a handful of universities teach COBOL, the original builders of COBOL systems retired years ago, and the documentation no longer reflects decades of repeated modifications to production code. When those developers left, the institutional knowledge they carried went too. Taken together, these conditions mean that fewer people understand the language with each passing year and that engineers who can read it are harder to find every quarter. This account of the skills shortage comes from Anthropic's article on COBOL modernization.